To save disk space, a developer stopped keeping full conversations from tests of a Claude-based restaurant booking agent and stored only pass or fail. Now one case has flipped to failing, and there is no way to see whether the agent picked the wrong date or skipped a step.

The claude-api skill's eval report builder gets each case's transcript from `traces/<id>_rep<k>.json`, where `<id>` is the case and `<k>` the repetition. It reads these files in every variant directory, meaning `baseline` as well as later versions like `v1`. When they are absent, the report offers no click-through from a score to the conversation, and the app's behaviour can't be audited.

The runner should write one trace per case and repetition: a JSON list of turns with roles `system`, `user`, `assistant`, `tool_call` or `tool_result`.